How much infrastructure an application can carry decides how to support Claude Fable 5.1 on complex visual inputs. Where the goal is the full benefit of letting the model analyze, crop, and verify repeatedly, run it as an agent and give it a container with the raw images or videos inside. Where operating that container would be excessive overhead, there is a smaller option that still improves results: an image-cropping tool offered by itself.